Where a redraft's context comes from, and where it is saved, depends on a setting under `## Matter workspaces` in the practice-level CLAUDE.md of Anthropic's regulatory-legal plugin. In-house users default to `Enabled` set to `✗`, which means practice-level context only. With workspaces on, an active matter's `matter.md` supplies context and overrides, and outputs go to:

```
~/.claude/plugins/config/claude-for-legal/regulatory-legal/matters/<matter-slug>/
```

Lacking an active matter, Claude is told to ask the user to run `/regulatory-legal:matter-workspace switch <slug>` or say `practice-level`. The `/policy-redraft` skill in anthropics/claude-for-legal follows this logic.